**In a `browser_state` block for Claude's beta Messages API, I figure a tab entry with an empty title and empty URL must be malformed. Am I wrong?**

Yes, such an entry is valid. A `BetaBrowserStateTabEntry` describes one open browser tab in the `tabs` inventory of a `browser_state` block. Its `title` and `url` describe the page the tab is currently showing and may be empty strings, and a blank tab legitimately has both empty. The `tab_id` field is the caller-assigned identifier for the tab. The `active` field marks the tab that is active after the call, and whenever `tabs` is non-empty, exactly one entry is marked.